Holly Li, product manager for Figma Make, stated Figma's design philosophy as "AI should meet designers where they are." In her explanation, a designer who has already crafted a design shouldn't have to start over, and Claude adds the interactivity while respecting every pixel placed. Speaking of the improvements the team saw with each Claude update, Li said in Anthropic's case study that a prompt now generates sophisticated designs with gradients, varied typography and thoughtful motion.